# Questions and Answers: Labels and Sign-Offs in `client-letter` Drafts

The `client-letter` skill in the legal-clinic plugin of Anthropic's anthropics/claude-for-legal repository drafts routine letters for law school clinics. Two pieces of text around each draft need attention before it goes out: one must be removed, and one must be checked against local rules.

**What is the bracketed tag near the draft?**
It is the review label, a note addressed to the student:

`[AI-ASSISTED DRAFT — requires review per plugin config supervision step]`

**Where is the label allowed to appear?**
Above the rendered template, or in a header that the student deletes before sending. It never goes inside the letter content. The skill's wording is direct: "If it ends up in the client-facing copy, the skill has failed."

**How do the templates close?**
They use a generic block naming the student, the student's status, the supervising attorney and the clinic's details:

```markdown
[Student name]
Law Student, Certified Legal Intern
Under the supervision of [Supervising Attorney]
[Clinic name] | [phone] | [hours]
```

**Is that block acceptable everywhere?**
Not necessarily. The skill tells students to check their jurisdiction's student practice rule, which can require disclosure language in letters signed by a law student. By the skill's account, most jurisdictions require students to identify themselves as a law student or certified legal intern and to identify the supervising attorney, while some require specific forms. The generic version must be conformed to the applicable rule before the letter is sent.

**What if the jurisdiction prescribes a specific form?**
The student adjusts the closing block to match that form, since the template wording is only a generic starting version.